**Calling a script that ships inside my plugin**

*My Claude Code plugin bundles `scripts/format.js`, and I want a hook to run it with `--fix`. A teammate's path has spaces in it. How should I write the command so it survives that?*

Use exec form, which a command hook enters when you set `args`. The resolved script path is passed to `node` as one argument, so you quote nothing:

```json
{
  "type": "command",
  "command": "node",
  "args": ["${CLAUDE_PLUGIN_ROOT}/scripts/format.js", "--fix"]
}
```

Shell form, with `args` omitted, can do the same job, but a shell tokenizes the string. The `${CLAUDE_PLUGIN_ROOT}` placeholder must then be quoted to handle paths with spaces or special characters:

```json
{
  "type": "command",
  "command": "node \"${CLAUDE_PLUGIN_ROOT}\"/scripts/format.js --fix"
}
```